Two colleagues at a hospital bring Claude very different problems. Marek, a developer, has a scheduling routine that runs too slowly. Adaeze, who teaches an ethics seminar, wants a careful treatment of a hard moral question for her class. Neither needs fresh information from the internet.

Both should use Claude's extended thinking feature, which lets Claude explore multiple angles before it reaches a conclusion. Its typical uses include solving mathematical problems, debugging code, and analyzing philosophical concepts.

Marek can enable extended thinking, paste his routine, and write, "optimize this algorithm for better performance." Adaeze can ask, "analyze the bioethics of organ donation from multiple perspectives." These are complex reasoning tasks that don't depend on recent info from the web, which is the kind of work extended thinking is best at.